A DevOps engineer built a Claude Code mod that shows deployment status just above the prompt. A colleague's timer mod appears there without trouble, while his status line is nowhere to be seen. He suspects that only one mod can use the space.

The space is called the band, and from Claude Code v2.1.323 each mod that draws there gets a row of its own; earlier releases shared one drawing among all mods. When one row is absent and another shows, there are three causes to check:

* The tree of elements his `ui.render` hook returns doesn't validate.
* All the rows combined go over a limit, because they share one tree's limits.
* A different mod hides his row or draws on top of it.

A debug log, from a session started with `claude --debug`, reveals the first two. Turning off other mods one at a time tests the third.